An API called too frequently in the Zoom Meeting SDK for Linux is reported as `SDKERR_TOO_FREQUENT_CALL`, and a failed memory allocation as `SDKERR_MEMORY_FAILED`. An uninitialized SDK gives `SDKERR_UNINITIALIZE`, while an unauthenticated one gives `SDKERR_UNAUTHENTICATION`. Missing devices map to `SDKERR_NO_AUDIODEVICE_ISFOUND` and `SDKERR_NO_VIDEODEVICE_ISFOUND`. Further failures are `SDKERR_INVALID_PARAMETER`, `SDKERR_NO_PERMISSION`, `SDKERR_INTERNAL_ERROR` and `SDKERR_SERVICE_FAILED`, and success is `SDKERR_SUCCESS`. The partner-built Zoom plugin's Linux reference tabulates these as codes of the type `SDKError`.